**Cutting cost and latency when the same search results are resent**

Applications that send the same retrieved document to Claude across many requests can lower both cost and latency by caching it. In the Claude API, prompt caching covers search results, subject to its minimum cacheable lengths. The document goes in a `search_result` block, and that block is marked with `"cache_control": {"type": "ephemeral"}` beside its `citations` setting, so one block is both cached and citable:

```json
{
  "type": "search_result",
  "source": "https://docs.company.com/guide",
  "title": "User Guide",
  "content": [{ "type": "text", "text": "..." }],
  "citations": { "enabled": true },
  "cache_control": { "type": "ephemeral" }
}
```